**Waiting versions and Plugins API uploads**

A waiting version is a Claude Enterprise plugin version, such as one saved in claude.ai, that is stored but unserved pending its content scan. Normally it is served automatically once its scan reads `completed` with `pass` or `warn`. An upload through the Plugins API can end that:

```
POST /v1/organizations/plugins/{plugin_id}/versions
```

When your upload becomes the served version, any wait is canceled. From then on, the formerly waiting version is served only if someone chooses it.